The "Comments and Activity Log" scenario, number 8 in Canopy's `BUILD_PLAN.md`, opens an issue's detail panel and checks its Activity tab. That tab must record the issue's creation, status changes and assignee changes. Comments have three requirements: a new comment appears with a timestamp, an edited comment shows an "edited" indicator, and markdown in a comment renders correctly. The file specifies Canopy, a JIRA-like project management app, and is part of the archived anthropics/riv2025-long-horizon-coding-agent-demo repository.